**Briefing: The Single-Variant Types of the Compliance Review API**

Anthropic's beta Compliance review API deals in review items, such as a message that Anthropic flagged for your organization to review. Three of its types each list exactly one variant, meaning one concrete form that the type takes. Two of the variant names, `BetaComplianceReviewMessageDetails` and `BetaComplianceReviewCreateMessageContent`, both contain the word "Message" and belong to different types, so each pairing is set out below.

*What is particular to this kind of item?* That is the job of `BetaComplianceReviewItemDetails`, which holds what is particular to one kind of review item. The variant listed under it is `BetaComplianceReviewMessageDetails`.

*Which type represents the stored call?* The stored copy of one call is `BetaComplianceReviewMessageContent`. It lists `BetaComplianceReviewCreateMessageContent` and no other variant.

*Why is the item readable?* `BetaComplianceReviewReadReason` states why a review item is readable. Its one listed variant is the object `BetaComplianceReviewSafeguardsReason`, which has the field `type: "safeguards_review"`. That reason means Anthropic flagged the item for your organization to review.

Written as definitions, the three pairings are:

```
BetaComplianceReviewItemDetails = BetaComplianceReviewMessageDetails
BetaComplianceReviewMessageContent = BetaComplianceReviewCreateMessageContent
BetaComplianceReviewReadReason = BetaComplianceReviewSafeguardsReason
```

The item details type describes what is specific to a kind of item, the message content type is the stored copy of a single call, and the read reason type explains why the item can be read.